**Q: My numbers live in pandas. What's the pattern for getting them into a deck or workbook made by Claude Skills?**

Extract or compute the values in Python first, then insert them into an f-string prompt. That is how the Claude Cookbook notebook "Claude Skills for financial applications" (October 15, 2025) prepares its beta Skills requests to `claude-sonnet-5-5`. For the Excel Skill it pulls revenue per quarter out of a pandas DataFrame. For the PowerPoint Skill it calculates year-over-year growth before writing the prompt, shortened here:

```python
q4_2024_revenue = 14500000
q4_2023_revenue = 12300000
yoy_growth = (q4_2024_revenue - q4_2023_revenue) / q4_2023_revenue * 100

executive_ppt_prompt = f"""
Create a 4-slide executive presentation for Q4 2024 financial results:
• Revenue: $14.5M (+{yoy_growth:.1f}% YoY)
"""
```

The prompt that Claude receives then contains the finished figure, formatted to one decimal place.